At a retail chain, the head of people operations hears that usage reports about Claude might name individual employees, and she asks who switched that on and when.

Smart Reports have an organization-wide setting that permits opening a report in the attributed rendering, the version that ties findings to individual, identified members. While the setting is off, no member at all can open that rendering. Whenever an organization admin sets it, the Compliance API records a `claude_insights_attribution_setting_updated` activity, available from GET `/v1/compliance/activities`:

```
GET /v1/compliance/activities?activity_types[]=claude_insights_attribution_setting_updated
```

The activity's `actor` shows who wrote the setting, and `created_at` gives the time. She should note that every write is logged, including one that leaves the value unchanged, so the activity's `previous_value` and `current_value` show whether the setting actually moved.